A sprint ticket at a pet-boarding platform reads "let the care-update writer sign in to Claude using the cluster's own tokens," and the developer has to list blockers. The feature is Workload Identity Federation (WIF) on the Claude API, and on Kubernetes three things must be in place.

First, the API server needs the `--service-account-issuer` flag. Most distributions configure it by default, kubeadm typically with `https://kubernetes.default.svc.cluster.local`, and a platform team can confirm the value.

Second, Anthropic needs the cluster's signing keys (JWKS) to validate signatures. Either the endpoint is open to the public internet over HTTPS on port 443, or the developer fetches the keys inside the cluster and registers them in `inline` mode.

Third, the developer's Claude Console access must allow creating service accounts, federation issuers and federation rules in the organization.